A developer at a design agency is building a small internal page that shows a friendly label beside each member of an Anthropic organization, such as "Administrator" or "Billing". To write a label for every case, she needs the complete set of roles she might receive.

Her data comes from `anthropic_organization_users`, a data source in the Anthropic Terraform provider (public beta) that returns an organization's users in an `items` list. Each item carries `role`, a read-only String holding the user's organization role. It has nine available values: "admin", "billing", "claude_code_user", "developer", "managed", "membership_admin", "owner", "primary_owner" and "user".

She writes nine labels, one for each exact string, keeping the lowercase letters and the underscores in "claude_code_user", "membership_admin" and "primary_owner". Because the provider is beta software, breaking changes may later require updates to her configuration.